Rate Limits is the name of a Developer Console tab that let developers view their current Claude API rate limits. Anthropic introduced it on June 27, 2024, at `https://console.anthropic.com/settings/limits`. The Usage and Cost tabs, which covered API usage and billing, were released in the Developer Console on that date as well.